**`base64` and `text` sources on a self-hosted server**

A `base64` source is the dependable way to send an image or document to a session on a self-hosted Claude Managed Agents server, and a `text` source is a second option for documents. A `url` source is conditional: in a user message it loads if the server calls the Claude API with no model gateway, and otherwise the model receives nothing but the URL. For workers, which you deploy to serve an environment, there's no such condition. A worker's tool result with a `url` source always gets a `400` error.